Inline visuals, which Claude builds inside chat answers, can carry controls for the user to operate, including sliders and elements to drag. In one example, a student asked why a planet speeds up near the sun. Claude built three linked views of the orbit, all tied to a single slider, and the trade-off between speed and distance played out in all three views together.